A data analyst at a grocery-delivery company owns a plugin for building weekly sales reports and keeps it synced from a Git repository. A developer helping her pushes an update on Monday morning, shortly before the report is due. His worry is what she will have in hand while the new content is still being checked.

A Claude Platform change dated January 7, 2027 covers this gap. Git-synced updates to member-owned plugins can now wait for their content scan, and during that wait the member keeps the version they already have.

The conditions match her case: the plugin belongs to a member, and the update arrives through Git sync. If Monday's update is waiting on its scan, she still has the earlier version. Seeing the old version after a push may simply mean that the scan is pending.